**Q: Do I need a separate headers helper script for every MCP server in Claude Desktop on 3P?**

One script can serve several servers. The `headersHelper` script of a `managedMcpServers` entry normally runs with the environment variable `CLAUDE_CODE_MCP_SERVER_NAME` set to that entry's `name`, so the script can tell which server is asking.

```sh
#!/bin/sh
case "$CLAUDE_CODE_MCP_SERVER_NAME" in
  brave-search) echo '{"X-Subscription-Token": "<key>"}' ;;
  exa-search)   echo '{"x-api-key": "<key>"}' ;;
  *) exit 1 ;;
esac
```

The `<key>` placeholders stand for however you retrieve the real keys. Three precautions apply to the variable: wrap it in double quotes, compare it with the names you expect, and never pass it on to another command.